**Q: A coworker told me our MCP server will stop working with clients unless we publish a Server Card. Do we need to rush this?**

No, your coworker is mistaken. Under SEP-2127 (created 2026-01-21), MCP Server Cards are optional and fully backward compatible with existing Model Context Protocol implementations. A card is an extra metadata document that helps clients discover a remote server before they connect.

If your server doesn't publish one, it keeps working through standard MCP connections and runtime discovery. The same holds on the other side: a client without card support can ignore cards and connect using its configured endpoints. The extension also requires no changes to core MCP protocol messages or connection flows.